**Email Campaigns in Claude with the Poptin Plugin**

"Email Marketing & Pop Ups - Poptin" is a plugin in the Claude marketplace, listed at claude.com/marketplace/plugins/poptin. Its purpose is to let a user run email marketing campaigns and manage popups and forms with Poptin from inside Claude.

The plugin has two kinds of parts. One is a connector named Poptin, which connects to mcp.popt.in. The other is a set of four skills, each covering one area of work: analyze-poptin-performance, manage-poptin-audiences, manage-poptin-email-campaigns and manage-poptin-popups.

For email, the marketplace listing describes a user drafting a newsletter or a promotional email, choosing an email template, and previewing exactly who can receive the campaign. The user also approves each send or schedule.

The skill assigned to this work is manage-poptin-email-campaigns. Its description covers the life of a campaign. It creates, edits and designs Poptin email campaigns, and it reviews launch readiness. It sends tests that have been approved, and it sends or schedules a campaign with confirmation. Existing campaigns can be managed through it as well.

Approval therefore appears at more than one point in the listing: tests are sent once approved, and sending or scheduling a campaign takes confirmation. The skill also has a stated boundary. It is meant for campaign work, and popup design falls outside it, even though the plugin as a whole deals with popups.